From 15 people in a room to a staff of 700 within two years, while serving over 60% of the Fortune 500: that is how Michael Truell summed up the growth of the company he co-founded, the AI coding platform Cursor. Speaking with Anthropic, he placed it among a whole new set of companies that had become possible and that have "different business physics," and he called the moment historically special and unprecedented.